# Descriptive types and request types for Claude API telemetry destinations

The Claude API's Telemetry Destinations endpoints manage the OpenTelemetry destinations that an organization registers. Two areas of a destination's configuration, its trace settings and its workspace coverage, each have a pair of types. One type describes the setting, and a second type, ending in `Params`, is the form in which a create or update request sets it.

| Area | Describes the setting | Set by a create or update request |
|---|---|---|
| Traces received | `TelemetryDestinationTraces` | `TelemetryDestinationTracesParams` |
| Workspaces covered | `TelemetryDestinationWorkspaces` | `TelemetryDestinationWorkspacesParams` |

The two areas differ in shape. `TelemetryDestinationTracesParams` is a single object holding the settings for the traces that the destination receives. Its fields can be omitted, and the result depends on the request. On create, an omitted field takes its default. On update, an omitted field keeps its stored value.

Workspace coverage is a choice among three variants on both sides:

| Variant of `TelemetryDestinationWorkspaces` | Variant of `TelemetryDestinationWorkspacesParams` |
|---|---|
| `TelemetryDestinationWorkspacesAll` | `TelemetryDestinationWorkspacesAllParams` |
| `TelemetryDestinationWorkspacesInclude` | `TelemetryDestinationWorkspacesIncludeParams` |
| `TelemetryDestinationWorkspacesExclude` | `TelemetryDestinationWorkspacesExcludeParams` |

Both columns answer the same question, namely which of the organization's workspaces a destination covers. The right-hand column is the one that belongs in a request. A create request is `POST /v1/organizations/telemetry_destinations`, and an update request is `POST /v1/organizations/telemetry_destinations/{destination_id}`.